Right after a bakery approves paying for its own Claude usage, a shift-scheduling app fires a welcome request. Occasionally that first request gets a `403`, and the developer considers retrying all refusals until they pass.

In Claude Platform OAuth linked billing (beta), sending the same request again after a `402` or `403` doesn't help while the cause lasts, so a general retry only repeats the failure.

The welcome request falls under the exception. A connection is the record that ties a customer's Claude organization to one of your user profiles. A new one usually works at once, but it can take about 10 seconds after the code exchange. If a connection that new gets `user_profile_billing_not_authorized`, wait until about 10 seconds have passed since the exchange, then send the request once more. Recording the exchange time lets the app tell this case from the rest.